**Remote control and SSH in a single Claude Science chat**

Remote control, the HTTPS method for connecting a machine to Claude Science, can share a chat with your own computer, so one conversation uses both. SSH is the method for running jobs on more than one server or cluster within the same chat. SSH commands run as you without a sandbox. Chats moved from the Claude Science app are an exception to the first point, since in most of them the remote machine replaces your computer.